Below `high` effort, handing Claude Sonnet 5.5 extra ways to inspect a technical drawing doesn't help. The gain begins at `high` and peaks at `xhigh` and `max`. Dense charts behave differently, since accuracy on them improves whatever effort level is set. In both cases, what produces the markedly better readings is a set of image tools that let the model crop, zoom, or execute code against the image.